**Incident write-up: `ant` was built but the shell could not find it**

*Summary.* An engineer built `ant`, the Claude API command-line tool, from source on a Linux machine. The build finished, yet the shell did not recognize the `ant` command.

*What was run.* The machine's Go toolchain met the requirement for a source build, which is Go 1.26.11 or later.

```bash
go install github.com/anthropics/anthropic-cli/v2/cmd/ant@latest
```

The engineer skipped any check and moved on to shell completion. That step failed too, since the completion script is generated by `ant` itself.

*Cause.* `go install` writes the binary to `$(go env GOPATH)/bin`. That directory was missing from `PATH`, the list of directories that the shell searches for commands.

*Fix.* The directory was added, and the installation was verified:

```bash
export PATH="$PATH:$(go env GOPATH)/bin"
ant --version
```

Completion was then generated with `ant @completion`, which produces scripts for bash, zsh, fish and PowerShell. This engineer uses zsh:

```bash
ant @completion zsh > "${fpath[1]}/_ant"
autoload -U compinit && compinit
```

Restarting the shell would have served in place of the second line.

*Follow-up actions.*
1. Setup instructions now call for `ant --version` directly after installing, whichever method was used.
2. They name all three methods, so that nobody builds from source by default: the curl install script covers macOS, Linux and WSL, `brew install anthropics/tap/ant` covers macOS through Homebrew, and `go install` remains for those who want a source build.
3. The `go install` entry states the Go version and the `PATH` step next to the command.